**Q: My understanding is that Zoom's Unreal wrapper was trailing the mobile and desktop Meeting SDK packages. Is that correct?**

It is correct for the snapshot that the partner-built Zoom plugin for Claude examined. The plugin's Unreal Meeting SDK versioning reference, in anthropics/knowledge-work-plugins, found that the Zoom Meeting SDK Unreal wrapper package version was behind the current mobile and desktop package streams "in this workspace snapshot." The Unreal package it observed was `v6.1.5.43366`, for Unreal Engine `v5.4.3`. The finding is limited to that workspace snapshot, so it describes how the package versions compared at that time. The reference filed it under its contradiction and drift notes.